**Apart from the app, deployment and file tools, what else is in Macaly Cloud's tool list?**

Six more tools complete the set of 20 in the Macaly Cloud plugin for Claude. Three are named for projects: `get_project`, `list_projects` and `run_project_command`. The other three are `list_teams`, `get_messages` and `skill_info`. They sit alongside seven app and deployment tools, such as `create_app` and `publish_app`, and seven file and media tools, such as `read_file` and `list_media`.